"Rank-1 from vectors" is an extension of the moment curve pattern in the math-olympiad skill's "Construction Patterns" file (anthropics/claude-plugins-official), for cases where matrices are needed instead of vectors. It uses rank-1 idempotents `A_i = v_i w_i^T`, each a projection onto `span(v_i)` along a complementary hyperplane. According to the file, these matrices turn vector genericity into commutator conditions: `[A_i, A_j] = 0` holds if and only if a specific determinant vanishes.